**Q: Our notes are full of symptoms that are ruled out, in the past, or belong to a relative. Am I right that Anthropic's clinical-note-extract skill has a per-field switch for tracking that?**

Yes, it is the optional `finding` key. Set it to `true` on a variable when assertion context matters, meaning a symptom, condition or exposure. The extraction worker, which reads each note, then classifies three independent axes following `references/assertion-classes.md`: `presence` (present, absent or possible), `temporality` (current, historical or hypothetical) and `experiencer` (patient, family_member or other). The example schema for this skill in the anthropics/healthcare repository marks home oxygen this way:

```json
"home_oxygen": { "desc": "is the patient on home O2", "finding": true }
```